Planning a six-month trip across several continents, a retired couple want cheap rooms for most nights and one expensive stay for their anniversary. Their question is whether a single hotel search tool reaches enough countries and enough price levels to serve the whole route.

The Claude marketplace listing for the ALL Accor plugin gives figures that bear on this. According to the listing, users can discover, compare and book rooms among 5,700+ Accor hotels and residences in 110+ countries. It describes the range as running "from smart economy to exceptional luxury", so both the ordinary nights and the anniversary fall within what the listing claims. The couple would use the three steps it names: discover properties at each stop, compare them, and book a room. The count covers Accor hotels and residences.